# Support Ticket: A Bare "[thinking]" Label After an Upgrade to Adaptive Mode

**Reported by a customer.** "We replaced our fixed `budgetTokens` setting with `ThinkingConfigAdaptive` and pointed our Java client at Claude Opus 5.6. The Claude API call succeeds and the answer prints, but the console shows `[thinking] ` followed by nothing. Here is our loop."

```java
for (ContentBlock block : client.messages().create(params).content()) {
    block.thinking().ifPresent(t -> System.out.println("[thinking] " + t.thinking()));
    block.text().ifPresent(t -> System.out.println(t.text()));
}
```

**Reply.** The loop is correct. It visits each `ContentBlock` in the response, prints thinking blocks behind a label, and prints text blocks as the answer.

The switch of mode was also right. Adaptive thinking, in which Claude works out dynamically when to reason and at what length, is the mode to use on Fable / Mythos 5/5.1/5.2, Opus 4.6+ and Sonnet 4.6+ in place of a fixed budget.

The blank comes from a request setting called display, which governs whether thinking text is returned. Its default is omitted on Fable 5/5.1/5.2, Mythos 5/5.1/5.2, Opus 4.7+ and Sonnet 5+. Opus 5.6 falls in that group, so `t.thinking()` yields empty text until the request opts in. Change the config to:

```java
.thinking(ThinkingConfigAdaptive.builder()
    .display(ThinkingConfigAdaptive.Display.SUMMARIZED)
    .build())
```

**Resolution.** The fix belongs in the `MessageCreateParams` builder; the printing code needs no edits.